A policy denies a tool call, or the call still awaits approval, and your worker executes it anyway. With a self-hosted Claude Managed Agents server, that is how a worker built on an earlier version of the official SDK behaves: it runs each call as soon as it arrives. To get a worker that pauses for required approvals and never runs denied calls, rebuild your production SDK worker on the latest SDK version.